**Questions and Answers: rust-analyzer-lsp on a Mac or by Manual Download**

*What is rust-analyzer-lsp, and where is it kept?*
It is a plugin that brings a Rust language server to Claude Code for code intelligence and analysis. It sits in the `plugins` folder of anthropics/claude-plugins-official on GitHub, the folder for plugins developed and maintained by Anthropic. Third-party plugins added earlier, and Anthropic's channel plugins, are in a different folder named `external_plugins`.

*Which files does it handle?*
Files ending in `.rs`. No other extension appears in the plugin's list of supported extensions.

*How does a macOS user install rust-analyzer with Homebrew?*
The plugin's README pairs the Homebrew package manager with macOS and gives a single command:

```bash
brew install rust-analyzer
```

*Can rust-analyzer be obtained without a package manager?*
Yes. The last installation option in the README is a manual download of pre-built binaries, which are already compiled programs. They come from the releases page at https://github.com/rust-lang/rust-analyzer/releases.

*Is that releases page part of Anthropic's repository?*
No. The binaries are published under rust-lang/rust-analyzer, the GitHub repository of rust-analyzer itself, whereas the rust-analyzer-lsp plugin is kept in anthropics/claude-plugins-official. The rust-analyzer project also has a website at https://rust-analyzer.github.io/, which the plugin's README links for more information.